Two jobs fall to the data-quality helper at a podcast hosting service: look up how a warehouse table is laid out, then open a ticket when a column looks wrong. The developer has one tool server for the warehouse and another for the code repository, and wonders how to refer to each tool in the instructions.

Those instructions form an Agent Skill (a `SKILL.md` file plus any supporting files that Claude loads when needed), and the servers speak MCP, the Model Context Protocol. Fully qualified references read like this:

```markdown
Use the BigQuery:bigquery_schema tool to retrieve table schemas.
Use the GitHub:create_issue tool to create issues.
```

Left of each colon is the MCP server's name: `BigQuery` or `GitHub`. Right of it is the tool inside that server: `bigquery_schema` or `create_issue`. Writing both halves avoids "tool not found" errors, which can occur when Claude sees only a bare tool name.